`BooleanSchema` defines a true-or-false field in a Model Context Protocol (MCP) elicitation form, which a server requests with `elicitation/create` to obtain non-sensitive information from the user via the client. The 2026-07-28 specification requires only `type: "boolean"`. A `title` string, a `description` string and a boolean `default` are optional additions.

```json
{
  "type": "boolean",
  "title": "Display Name",
  "description": "Description text",
  "default": false
}
```